A museum volunteer uses an app that answers questions about long exhibition catalogues stored as PDFs. The answers read well, but she has no way to tell whether a date came from the catalogue or was misread, so she has to take each reply on faith.

Claude's citations feature, which developers can turn on when sending PDFs to Claude with Amazon Bedrock, targets this trust problem. It shows exactly where information comes from in the source documents. The app's developer enables it by adding `"citations": {"enabled": True}` to the dictionary that describes the PDF. Claude then tracks where it finds information and includes citation data in its response. That data names the document, the page numbers and the exact supporting text, so the volunteer can open the catalogue and check the date herself.